**Lasting Advantage or Plateau: The Contrast in "Building AI agents for the enterprise"**

Anthropic's April 30, 2026 article "Building AI agents for the enterprise" sets two possible results of workplace AI against each other. The company acknowledged that gains in adoption had been significant, yet it said that which result AI will produce remained an open question.

**The weaker result.** AI might deliver only incremental gains, and those gains might plateau within a quarter.

**The stronger result.** AI might instead produce lasting advantages.

After posing the question, Anthropic described the enterprises that it said were pulling ahead. By its account, these companies embed agentic AI in three places: the way employees work, the way processes run, and the range of products that are possible. They also encode institutional knowledge into systems that compound over time. Anthropic said the returns these enterprises see are difficult for competitors to replicate.

Near its end, the article names one trait shared by the strongest performers. "The companies getting the biggest returns from AI are being deliberate about how they teach it to employees, where they apply it, and what they build next," Anthropic wrote. The claim covers three decisions: how staff are taught, where AI is applied, and what gets built afterward.